Devi maintains a nightly script that copies her agency's activity events into a log tool, and she wrote her own sorting step to put the events in time order. The Compliance API in Claude for Government can do that ordering for her. Release 2026.11.19.1 changed the API to honor the `order` parameter, which it had ignored before.

With `order=asc`, events come oldest first, and the paging parameter `after_id` moves toward newer events. The accepted values are `asc` and `desc`, and any other value returns a `400`.

The release marked this as a breaking change, so Devi checks what her script already sends. A leftover value such as `order=oldest`, which was ignored earlier, now gets a `400`, and a leftover `order=asc` now takes effect and makes `after_id` page toward newer events.